**`request_uri` and the authorization code: validity windows**

`request_uri` is the value that the pushed authorization request (PAR) endpoint returns in Claude Platform OAuth (beta), and the app passes it to the approval page. It is valid for 10 minutes and works once. The authorization code, which arrives as `code` on the app's redirect URI after the person approves, is valid for 5 minutes and is also single use.